**Q: Do I have to write out a schema for every editing command before Claude can use the text editor tool?**

You don't. Anthropic defines the schema for the text editor tool, so a Messages API request can supply it with just a type and a name. The type shown here is `text_editor_20250728`, and the name is `str_replace_based_edit_tool`. In the Python SDK, with the model `claude-opus-5-6`:

```python
client = anthropic.Anthropic()

response = client.messages.create(
    model="claude-opus-5-6",
    max_tokens=1024,
    tools=[{"type": "text_editor_20250728", "name": "str_replace_based_edit_tool"}],
    messages=[
        {
            "role": "user",
            "content": "There's a syntax error in my primes.py file. Can you help me fix it?",
        }
    ],
)
```

That two-field entry in `tools` is enough to give Claude the tool. Carrying out the commands Claude requests remains your application's job.